**Design Note: Writing Procedures as Agent Skills for Portability**

*Context.* Our team wants to capture internal procedures once and use them with Claude in several places: in Claude Code, in an application built on the Claude API, and possibly in our own agent platform later. We propose writing them as skills, which are folders of instructions, scripts, and resources that Claude loads when a task makes them relevant.

*Authoring cost.* Skills are written as Markdown instructions. Simple ones require no coding, so analysts and managers can contribute alongside engineers. Where a procedure needs more advanced functionality, an engineer can attach executable scripts to the custom skill.

*Reach within Anthropic's products.* Skills are available in Claude Code. For API users they are available in beta, to anyone using the code execution tool. Two consequences follow for the API application: it must use the code execution tool, and our plans should record that this path is a beta.

*Lock-in.* The Agent Skills specification is an open standard, published at agentskills.io. Skills we write are not locked to Claude, because the same format works across AI platforms and tools that adopt the standard. The condition matters, so before counting on another vendor's tool we should check whether it has adopted the standard.

*Our own platform.* Developers who implement skills support in their own platforms can use a reference Python SDK. If we add skills to our agent platform, we would begin with that SDK and the specification.

*Decision.* Write procedures in the Agent Skills format, in Markdown first, with scripts attached only where a procedure needs them.